**How to send a `completion/complete` request in MCP**

A Model Context Protocol (MCP) client uses `completion/complete` to ask a server for completion options for an argument. These steps follow schema version 2026-07-28 and request suggestions for the `language` argument of a prompt called `code_review`.

1. Start with the envelope, whose type is `CompleteRequest`. All four fields are required: `jsonrpc` set to `"2.0"`, an `id` of type `RequestId`, `method` set to `"completion/complete"`, and `params`.
2. Add `_meta` to `params`. It is a required `RequestMetaObject`. The example below carries the protocol version `"2026-07-28"`, client info naming `ExampleClient` at version `1.0.0`, and empty client capabilities.
3. Set `ref` to say what the argument belongs to. It accepts either a `PromptReference` or a `ResourceTemplateReference`. A prompt is identified with `"type": "ref/prompt"` and its `name`.
4. Fill in `argument` with two strings, both required. `name` is the argument's name, and `value` is what the server uses for completion matching.
5. Leave out `context` if there is nothing more to tell the server. It is the one optional member of `CompleteRequestParams`.

```json
{
  "jsonrpc": "2.0",
  "id": "completion-example",
  "method": "completion/complete",
  "params": {
    "_meta": {
      "io.modelcontextprotocol/protocolVersion": "2026-07-28",
      "io.modelcontextprotocol/clientInfo": {
        "name": "ExampleClient",
        "version": "1.0.0"
      },
      "io.modelcontextprotocol/clientCapabilities": {}
    },
    "ref": {
      "type": "ref/prompt",
      "name": "code_review"
    },
    "argument": {
      "name": "language",
      "value": "py"
    }
  }
}
```

This message travels from client to server and asks for values of `language` that match `py`.